**Q: I've built agents before and like ablation tests. Does the agent-sdk-workshop Chief of Staff breakout suggest anything to strip out?**

Yes, the Chief of Staff breakout in Anthropic's agent-sdk-workshop suggests two removals, both made in the component selection of `config.py`. First, take out the `memory` tool and see how much worse the agent gets at remembering the executive's stated preferences between runs. Second, remove the sub-agents entirely. The starting config enables two, `summarizer` and `writer`, and the question is whether the agent's drafts get messier once it can't delegate to `writer`. Both are posed as open questions, so run the agent after each removal and read what it produces.